**Q: I moved my agent from TypeScript to Python and assumed the hooks would carry over one for one. Is every hook event in both versions of the Claude Agent SDK?**

No. Hooks are callback functions that run your code when an agent event happens, and the Python Claude Agent SDK supports only part of the event list. Ten events work in both Python and TypeScript:

- `PreToolUse`, `PostToolUse`, `PostToolUseFailure`
- `UserPromptSubmit`
- `Stop`
- `SubagentStart`, `SubagentStop`
- `PreCompact`
- `PermissionRequest`
- `Notification`

Every other hook event is TypeScript-only. That includes `SessionStart` and `SessionEnd`, along with events such as `PostCompact`, `StopFailure` and `PermissionDenied`. Check each event in your TypeScript `hooks` object against those ten names before you port it to `ClaudeAgentOptions` in Python.